**Q: Our eval says everything is fine, but the shipped product behaves worse. What should we look at?**

Check whether you are evaluating the setup you actually ship. The audit checklist in Anthropic's eval-audit-and-sweep skill calls an eval that measures a different setup from production a very common failure mode, and describes your symptom almost exactly: the eval says "fine" and production says otherwise. Its instruction to Claude is to diff the two configurations explicitly. The items to compare are the system prompt, the tool definitions, the model version, the temperature and any scaffolding around the model.